Time spent preparing an answer for a workflow thread may outlast the thread in Claude Managed Agents (beta). The end of a dynamic workflow run is only the latest point for archiving: the server may archive a thread earlier, once it has returned its result or the run has finished with it. A thread that is running or waiting on your client is stopped before being archived, whether at the run's end or sooner. Any call from it that you haven't yet answered is then void.